Listing users, roles, groups, and organizations across a whole Claude Enterprise tenant takes a key that covers the tenant's parent organization. The results then span linked claude.ai organizations and linked Claude Console organizations alike, and they come from the Compliance API directory endpoints. Retrieving chats, files, projects, project attachments, or sessions is limited to Claude Enterprise data and belongs to the content endpoints. Within that group, claude.ai chats, files, and projects are returned by the chat, file, and project endpoints.